The endpoints for agents, sessions and environments are the ones covered by the data-handling terms of Claude Managed Agents, a beta feature:

```text
/v1/agents
/v1/sessions
/v1/environments
```

Under those terms, none of the three is eligible for HIPAA. They are also not eligible for zero data retention (ZDR), apart from self-hosted Managed Agents under Legacy ZDR.